**`processAudio` in the Zoom plugin's RTMS example**

`processAudio` handles audio messages in the Zoom RTMS (Realtime Media Streams) example from the Zoom plugin in Anthropic's knowledge-work-plugins repository. The audio is PCM 16-bit, 16kHz, mono. The function decodes the base64 `message.data` into a buffer and passes it to a transcription service, with OpenAI Whisper and Deepgram named as examples.

```javascript
function processAudio(message) {
  // Audio format: PCM 16-bit, 16kHz, mono
  const audioBuffer = Buffer.from(message.data, 'base64');
  
  // Send to transcription service (e.g., OpenAI Whisper, Deepgram)
  transcriptionService.processChunk(audioBuffer, {
    sampleRate: 16000,
    channels: 1,
    format: 'pcm_s16le'
  });
}
```